To cover one application's Claude traffic and leave another's out, give the two applications different workspaces and enable the feature in only one. That split is needed on Claude Models on Google Cloud (Anthropic managed) because Enterprise Frontier Safeguards, a beta feature, reaches all requests and all models in any workspace that has it turned on. Pick something other than the Default Workspace for the covered traffic, since the feature isn't available there.